Adding new turns at the end is the safe way to extend a Claude Haiku 5.5 conversation that returns thinking blocks (content blocks holding the model's reasoning) to the Messages API. Altering the `system` prompt, the `tools` list or past `messages` between requests should stop after migration. The account needs to stay constant too: each saved conversation goes back through the one that generated it. The first practice is called keeping the conversation append-only.